**Two operators for Claude on Google Cloud**

"Anthropic managed" and "Google managed" are the labels that separate the two ways of using Claude through a Google Cloud project, and each label names the operator. Under Claude Models on Google Cloud (Anthropic managed), Anthropic runs the Claude API. Under Claude Models on Google Cloud (Google managed), Google runs the Claude models as one part of Agent Platform, a Google Cloud service. Both are used through your Google Cloud project.